`standardwebhooks` is the Python module, installed with `pip install "anthropic[webhooks]"`, that supplies the error a Flask handler catches when a Claude Managed Agents (beta) webhook fails verification. The handler passes the body as text plus the headers to `unwrap()`, returns 400 on failure, branches on `event.data.type`, fetches the resource by ID and returns a `2xx`. The client reads `ANTHROPIC_WEBHOOK_SIGNING_KEY` from the environment.

```python
from flask import Flask, request
import anthropic
import standardwebhooks

client = anthropic.Anthropic()
app = Flask(__name__)


@app.route("/webhook", methods=["POST"])
def webhook():
    try:
        event = client.beta.webhooks.unwrap(
            request.get_data(as_text=True),
            headers=dict(request.headers),
        )
    except standardwebhooks.WebhookVerificationError:
        return "invalid signature", 400

    if event.data.type == "session.status_idled":
        session = client.beta.sessions.retrieve(event.data.id)
        print(session)
    return "", 200
```